**Worked Example: Clearing a Morning Inbox with the Spark Plugin**

In this illustrative scenario, Dana uses Spark, a Claude marketplace plugin that lets her ask Claude about her inbox and have it read threads, organize mail and draft replies inside one conversation.

**Step 1: Gathering context.** Dana asks what a supplier wrote about a delivery. The plugin lets Claude search emails and read the full thread, including message bodies and attachments. Its reading features also cover browsing emails, listing folders, looking up contacts and reviewing meeting transcripts, so Dana can ask what last week's meeting transcript says about the same delivery.

**Step 2: Triage.** She asks Claude to archive the newsletters, pin the supplier thread, snooze a reminder and assign one message to a colleague. These are triage actions, a group that also includes moving, labeling, marking as done, sharing with the team and delegating messages. They work only because Dana has enabled write access for this account.

**Step 3: Drafting.** Dana requests a reply to the supplier based on a saved template, with a file attached, and has the draft shared with a teammate for review. New emails and forwards can be created as well. Drafting also relies on write access.

**Step 4: Commenting.** The thread is shared, so she has Claude post a team chat comment on it for her colleagues.

**Step 5: Sending.** The plugin supports sending now or scheduling for later, but sending drafts requires send access. Dana has not enabled it for this account, so Claude cannot send the reply through the plugin until she does.